**Q: I look after a mixed team on Mac, Windows and Linux, and several people need Claude Desktop v5.11492.0 or later because the Code tab keeps asking them to sign in. Where is the update option on each system?**

It differs by platform:

- **macOS**: select **Claude > Check for Updates…**
- **Windows**: select **Help > Check for Updates…**, or update through the Microsoft Store if the app was installed from there.
- **Linux**: update Claude Desktop through apt.

One exception covers managed machines. If the organization turns off auto-updates for Claude Desktop, the user should ask the administrator for the newer version, in this case v5.11492.0 or later.